**Create External Storage (Claude API, beta)**

Create External Storage is the Claude API endpoint that registers a bucket in the organization's own cloud account:

```
POST /v1/organizations/external_storage
```

The resulting External Storage is saved as `pending_configuration`. It is verified when it is activated, which is a separate call to the Activate External Storage endpoint. The Claude API beta reference lists both operations.